**Q: On follow-up requests in a Claude tool loop, how does Claude see the earlier tool calls? Do I reassemble the transcript every time?**

Claude sees them because each request to the Claude API includes the complete prior context in `messages`, but you don't need to rebuild that array per request. Create one list before the agentic loop (the `while` loop that runs tools until `stop_reason` stops being `"tool_use"`), append to it as the conversation grows, and pass the same list every time. In Python with the Anthropic SDK:

```python
messages = [{"role": "user", "content": "Schedule a weekly standup for 4 weeks."}]

# inside the loop, after running the requested tools:
messages.append({"role": "assistant", "content": response.content})
messages.append({"role": "user", "content": tool_results})
```

Here `response` is Claude's latest reply and `tool_results` is your list of `tool_result` blocks. The next `client.messages.create` call receives `messages=messages`.